Connecting a work or school account to Claude does not widen what a person can see in Microsoft 365. A SharePoint folder closed to them stays closed, sharing settings still apply, and a colleague's private email or files remain out of reach. One limit matters for security reviews: Microsoft Purview data loss prevention (DLP) policies are not evaluated by the connector itself. This behavior comes from the delegated permissions that Claude's Microsoft 365 connector uses, under which Claude operates with exactly the user's access.